**Standalone Claude Design at claude.ai/design**

Standalone Claude Design, at claude.ai/design, closes on December 14, 2026. Until then, Team and Enterprise admins control it through its own setting in Organization settings > Claude Design, which is separate from the Design artifact template. Users' existing projects stay at claude.ai/design until it closes, and up to 60 of them also appear in the Artifacts tab in Claude.